After a large refactor touching many files, Priya suspects her review in Claude Code stopped listing problems before it ran out of them. She has been splitting the branch into pieces and reviewing each one to get more results.

The `--max-findings` flag on `/code-review` changes the cap directly. In Claude Code v2.1.288 or later, `--max-findings <n>` reports up to `n` findings in place of the review's usual limit, and `--max-findings all` lifts the limit:

```text
/code-review --max-findings all
```

One ceiling remains. If the review reports through the `ReportFindings` tool, it reports at most 32 findings. Claude uses that tool in a host application that requests the findings list, such as the desktop app. In a terminal session, or a `-p` run with text or JSON output, Claude reports findings as text in the reply instead.